# Small, larger and very large imports compared

How the tres-import-contacts skill in the TRES Finance plugin for Claude Code sends its requests depends on the size of the file. The skill states that the TRES API has no bulk endpoint for contacts, so every address is written with its own calls. One row costs a `setCustomAccountName` GraphQL mutation for the name, plus a `setCustomAccountNameLabelTags` mutation when the row has tags. A row without tags costs only the first call.

| Import size | How calls are sent | What the user sees |
|---|---|---|
| Under 20 contacts | All name mutations in parallel, then all tag mutations in parallel | The summary at the end |
| Larger imports | Batches of 10 parallel calls | Progress every 25 contacts, such as "Imported 25/142..." |
| More than 500 rows | Batches of 10 parallel calls, as for any larger import | A warning that the import will take a while and a request for confirmation, then progress |

The skill calls the all-at-once approach for small files "fast and safe". Its reason for capping larger imports at 10 parallel calls is to avoid overwhelming the API.

One rule is the same at every size. If a mutation fails for a particular address, Claude is told to log the error and move on to the next row, without stopping the entire import. The failures are collected as the run proceeds so that they can be listed in the final summary.